A customer experience analyst at a bicycle shop chain would like the website to notice when the chat opens or closes and when a conversation with the bot begins or finishes. She asks the site's developer which signals to listen for. The virtual-agent skill of the Zoom plugin, a partner-built Claude plugin in anthropics/knowledge-work-plugins, lists four events that a Zoom Virtual Agent host app reacts to:

```text
open
close
engagement_started
engagement_ended
```

The host app is the web or mobile application that embeds the Zoom Campaign SDK (`zcc-sdk.js`). Reacting to these events is step five of the skill's seven-step lifecycle. The developer registers the event callbacks at step three, after waiting for readiness, and starts or shows the engagement at step four. The name `open` appears twice in the lifecycle, once as a way to start the engagement and once as an event.